Editing an existing item is possible for a Claude Tag bundle's credentials and domains in the Anthropic Go SDK, because the beta `Credentials` and `Domains` resources offer `Update` beside `New`, `Get`, `List` and `Delete`. Targets are the exception. They can be created, fetched, listed and deleted, yet no method for updating one is listed on `client.Beta.Organization.ClaudeTag.Bundles.Targets`, whose complete set is shown here.

```go
client.Beta.Organization.ClaudeTag.Bundles.Targets.New(ctx, bundleID, newParams)
client.Beta.Organization.ClaudeTag.Bundles.Targets.Get(ctx, targetID, getParams)
client.Beta.Organization.ClaudeTag.Bundles.Targets.List(ctx, bundleID, listParams)
client.Beta.Organization.ClaudeTag.Bundles.Targets.Delete(ctx, targetID, deleteParams)
```